# How to Name a Custom `_meta` Key in MCP

In the Model Context Protocol (MCP), `_meta` is the property or parameter through which clients and servers attach extra metadata to their interactions. MCP keeps certain key names for protocol-level metadata, and implementations MUST NOT make assumptions about the values found at those keys. The steps below, based on specification revision 2026-07-28, produce a valid key that stays out of reserved territory.

1. **Decide on a prefix.** A key consists of an optional prefix and a name. A third-party extension uses its own vendor prefix, whereas official MCP extensions place their keys under `io.modelcontextprotocol/`.

2. **Write the prefix in reverse DNS order.** Implementations SHOULD write `com.example/` rather than `example.com/`. A prefix MUST be a series of dot-separated labels with a slash at the end.

3. **Check each label.** It MUST start with a letter and finish with a letter or digit. Letters, digits and hyphens are allowed in between.

4. **Look at the second label.** If it is `modelcontextprotocol` or `mcp`, the prefix belongs to MCP. That rules out `io.modelcontextprotocol/`, `dev.mcp/`, `org.modelcontextprotocol.api/` and `com.mcp.tools/`. Position matters: `com.example.mcp/` is free to use, since its second label is `example`.

5. **Choose the name.** Unless it is empty, the name MUST begin and end with an alphanumeric character (`[a-z0-9A-Z]`). The interior MAY include hyphens, underscores, dots and alphanumerics.

6. **Document the key.** For official and third-party extensions alike, the extension's documentation is where its `_meta` keys are specified.

A key that passes every step looks like this:

```json
{
  "_meta": {
    "com.example/build_id": "a1"
  }
}
```